**The `REPO:` and `PR NUMBER:` lines in a Claude Code Action prompt**

`REPO:` and `PR NUMBER:` are two lines placed ahead of the task text in the `prompt` input of Claude Code Action v1.0. They supply the repository and pull request context. The migration guide marks this as important: for PR reviews, always include that context in the prompt, which ensures Claude knows which PR to review.

```yaml
prompt: |
  REPO: ${{ github.repository }}
  PR NUMBER: ${{ github.event.pull_request.number }}

  Review this PR for security issues
```